"Upload plugin" is the option in Claude for adding a custom skill, a skill you create to teach Claude your specific workflow. Package the skill folder as a ZIP file, click "Plugins" in the sidebar or go to claude.ai/plugins, click "Add," select "Upload plugin," and upload the ZIP. The skill then appears under Your plugins. If your sidebar still shows Customize, go to Customize > Skills instead, click "+", click "+ Create skill," and select "Upload a skill."